Ingrid is writing a validator for incoming one-way messages in her Model Context Protocol (MCP) client. It rejects any message whose params lack a metadata block, and valid traffic keeps getting dropped.

Those messages are notifications, which expect no response, and her rule is too strict. In the MCP 2026-07-28 schema, `NotificationParams` holds the params common to any notification, and its `_meta` field is optional:

```ts
interface NotificationParams {
  _meta?: NotificationMetaObject;
}

interface NotificationMetaObject {
  "io.modelcontextprotocol/subscriptionId"?: RequestId;
  [key: string]: unknown;
}
```

`NotificationMetaObject` extends `MetaObject`, the general type for `_meta` contents, so every `MetaObject` key naming rule still applies. The one notification-specific key it adds, `"io.modelcontextprotocol/subscriptionId"`, is itself optional in the type. Ingrid changes her validator to accept a missing `_meta`, accept one without the subscription key, and check the names of whatever keys are present.